Architecture visualization is one of the Claude-powered features of cubic, an AI code review platform that selected Claude Sonnet 4. When data flows change, Claude automatically generates architecture diagrams. According to Anthropic's customer case study on cubic, the purpose of the diagrams is to show reviewers the broader impact of the change that they are reviewing.